When Claude won't let an Ultra subscriber put an artifact on their profile, a few causes are worth checking. The artifact may come from a Team or Enterprise organization, which rules it out. It may be a copy of someone else's work whose original isn't public and which you weren't invited to edit. Certain older copies and certain artifacts edited by others are also blocked, and taking away other people's edit access may be needed first. The profile could also be full, since the limit for a Claude profile (a beta feature) is 100 artifacts.